Claude for Google Workspace, a beta sidebar extension, handles different jobs in each of its three apps. In Google Docs it drafts, rewrites, shortens, and restructures long documents. In Google Sheets it builds spreadsheet models, explains how a value is calculated, writes and repairs formulas, cleans up data, and adds charts. In Google Slides it creates new slides, splits crowded ones, tightens wording, and restyles decks. It edits the open file directly in every case.